**Style guide: naming, describing and splitting memory stores**

These house rules cover memory stores, the beta Claude Managed Agents feature that keeps text documents available to an agent from one session to the next.

**Rule 1: write the `description` for the agent.** The platform passes this field to the agent to tell it what the store contains, so it should name the contents.

**Rule 2: leave the location to the platform.** Where a store is mounted as a sandbox directory, a note describing each mount is added to the system prompt automatically and tells the agent where to look.

**Rule 3: store knowledge that later sessions need.** User preferences, project conventions, earlier mistakes and domain context all qualify. A store is scoped to the workspace, and its documents are text optimized for Claude.

**Rule 4: give each topic its own small file.** One memory (a single document at a path) is capped at 100 kB, about 25k tokens, and a store holds at most 10,000 memories. Many small, focused files are the advised structure, and a few large ones are not.

This Python SDK snippet applies the rules. It creates the store, then performs the optional seeding step before any agent runs:

```python
store = client.beta.memory_stores.create(
    name="Mobile App Conventions",
    description="Branch naming and release rules for the mobile app.",
)

client.beta.memory_stores.memories.create(
    store.id,
    path="/branch_naming.md",
    content="Feature branches start with the ticket number.",
)
client.beta.memory_stores.memories.create(
    store.id,
    path="/release_rules.md",
    content="Releases are cut on Tuesdays.",
)
```

Each seeding call takes the store ID first, followed by `path` and `content`. The 100 kB cap applies to seeded memories in the same way as to any other memory.